More than one `tool_use` block in `response.content` is the sign to look for when checking whether `claude-opus-5-6` called several tools at once. In this Claude API Python SDK example, `client` is an `Anthropic()` instance, `messages` asks for the weather and time in two cities, and `tools` defines a weather tool and a time tool:

```python
response = client.messages.create(
    model="claude-opus-5-6", max_tokens=1024, messages=messages, tools=tools
)
tool_uses = [block for block in response.content if block.type == "tool_use"]
if len(tool_uses) > 1:
    print("✓ Parallel tool calls detected!")
else:
    print("✗ No parallel tool calls detected")
```

The first branch confirms parallel tool use.